**Worked example: reporting on a finished batch in Ruby**

Suppose a team submitted a Claude API Message Batch, a group of message requests processed together, using `claude-opus-5-6` through the Ruby SDK. The batch has ended, and the team wants one line of output per request. The stored ID is in `batch_id`.

```ruby
client.messages.batches.results_streaming(batch_id).each do |entry|
  result = entry.result
  case result.type
  when :succeeded
    text = result.message.content.filter_map { |block| block.text if block.type == :text }.join
    puts "[#{entry.custom_id}] #{result.message.stop_reason}: #{text}"
  when :errored
    puts "[#{entry.custom_id}] #{result.error.error.type}"
  else
    puts "[#{entry.custom_id}] #{result.type}"
  end
end
```

The first branch handles entries that carry a message. Content is a list of blocks, so `filter_map` picks the text out of the `:text` blocks and `join` merges it into one string. The line also prints `stop_reason`, because a refusal or a truncated answer still counts as `:succeeded`. Without that field, the report would present such replies as finished work.

For `:errored` entries, the second branch prints the kind of error through the nested path `result.error.error.type`. The `else` branch picks up the two remaining types, `:canceled` and `:expired`, and prints the type itself.

Two housekeeping calls help around this report. To find a batch ID among the team's batches, iterate with `client.messages.batches.list.auto_paging_each`. If a batch was submitted by mistake, `client.messages.batches.cancel(batch_id)` cancels it.